The Adobe Journey Optimizer (AJO) listing in the Claude marketplace names seven tools, served by the AJO MCP server, which is in beta:

```
ajo_list_sandboxes
ajo_list_campaigns
ajo_get_campaign
ajo_list_journeys
ajo_get_journey
ajo_list_channel_configurations
ajo_get_loyalty_challenges
```

Every name begins with the prefix `ajo_`. Four of the seven continue with `list` and three continue with `get`. Campaigns and journeys each appear in two tool names, one of each kind.